**Q: I want to try a random MCP server I found online. Does the MCP Inspector assume servers are trustworthy?**

No. The MCP Inspector (v2) exists to connect to servers you have not vetted, so it treats whatever a server under test sends as hostile input and handles it in one of three ways. Some of it is escaped, such as control characters shown in the CLI, mcpdo and the TUI. Some is sandboxed, such as MCP App frames. Some is bounded, such as schema pattern checks and the streamed response bodies recorded in the Network log.

These measures apply to what a server sends. A stdio server is also a local process running with your user's privileges, so wrap one you don't trust in a container.